An interactive canvas in Claude.ai is a visual that Claude builds directly inside a chat conversation for the user to manipulate. It can start out blank. For a statistics learner, that might be an empty scatter plot: the user clicks to place data points, drags any of them to a new position, and watches the fitted line respond to each move. The learner supplies the data by hand and sees the effect of every change in the same conversation.